A designer-turned-developer adds a confirmation question to an `ant` CLI command. It works well at a keyboard, but a colleague who runs the tool from unattended nightly jobs asks what happens when nobody is there to answer.

`REVIEW.md` in anthropics/anthropic-cli covers this case in its repository-specific rules. Reviewers report as Important any new prompt, full-screen view or browser launch that has no route for a script. The file accepts two kinds of route: a flag that skips the interactive step, or an error that names the alternative.

The developer has to provide one of them. She can add a flag that bypasses the question, or she can have the command return an error telling the caller what to use instead. The same requirement would apply if she had opened a full-screen view or launched a browser.